"blocked by the network egress proxy" is a message that Claude Tag (Claude in Slack) can show in an Anthropic-hosted environment. It comes from Claude's built-in fetch tool, which opens pages according to the network access setting of the environment, the compute configuration the channel's sessions run in. Adding a domain entry (a hostname allowed in a bundle) doesn't clear this message. The fix is to give the channel an environment whose network access allows the host.